Building portfolio tables and generating refreshable Excel formulas are two tasks a Claude user can do with portfolio monitoring and reporting data through a marketplace plugin. The table-view tools are `views_table_query_guide` and `views_render_table`, while the Excel tools are `excel_functions_list` and `excel_formulas_validate`. These four tools ship in the Lumonic plugin, listed in the Claude marketplace.